Each response with `stop_reason: "pause_turn"` has to remain in the `messages` list for later Claude API requests, not only the most recent one. These responses come from the server-side tool loop (web search, code execution and similar) reaching its iteration limit, and one turn can pause several times. A later response can open with the result of a tool call that an earlier paused response made. If that earlier response was dropped, the tool call is missing from the conversation and the API returns a 400.